A freelance designer has been handed a slide deck in soft pinks and browns and asked to make a matching printed handout. He needs the exact color values, since guessing by eye would leave the two pieces slightly different. The client tells him that the deck uses Desert Rose, a theme from the theme-factory skill in Anthropic's GitHub repository anthropics/skills.

The theme's file, `skills/theme-factory/themes/desert-rose.md`, lists a palette of four colors, each with a hex code (a six-digit color value written after a `#` sign):

- Dusty Rose: `#d4a5a5`
- Clay: `#b87d6d`
- Sand: `#e8d5c4`
- Deep Burgundy: `#5d2e46`

These four make up the whole Desert Rose palette. The designer can enter each code into his layout program and build the handout from the same Dusty Rose, Clay, Sand and Deep Burgundy as the slides.